"Are any cargo bikes free at the harbor dock?" A bike rental chatbot built on the Claude Messages API can look that up in milliseconds, and its developer wonders whether the lookup needs the background machinery used for the app's slow monthly reports.

It doesn't. For a call that finishes right away, the application reads the `tool_use` block, which is Claude's request to run the tool, and answers with a `tool_result` block in a `user` message. The result's `tool_use_id` identifies the call being answered.

One warning applies when the same loop also runs async tools, whose work continues in the background. If the quick lookup fails, the error shouldn't end the loop. The application answers the call with a `failed` result, shown here in Python:

```python
{
    "type": "tool_result",
    "tool_use_id": tool_use_id,
    "content": "harbor dock: the availability lookup failed.",
    "status": "failed",
}
```

Otherwise, the program loses Claude's response and any late results from background calls that it was about to send.